**Finding the noise floor, with a full or a limited budget**

The noise floor of a Claude API latency comparison is the gap between two runs of the current, unchanged setup on the project's eval (its quality test set). Seeing it requires enough repeats, which starts with running the current setup twice. Runs are billed, and a budget may not hold those repeats across the whole eval. In that case a slice of the eval can stand in. An outcome obtained from a slice is reported as a direction, such as faster or slower, and never as a number.